Tampering that happens after a model or piece of software has been deployed might go unnoticed if its signature was checked only at deployment time. Anthropic addresses this gap with two measures: signatures applied to both models and software at each stage up through production, and verification at runtime to confirm that integrity still holds. The "Zero Trust for AI Agents" guide groups these measures under cryptographic signing, part of managing supply chain risks.